**Our events never carry `user_profile_id`, so an `axt-verify` older than `v0.2.0` should keep working after the log moves to `0x02`, shouldn't it?**

It won't. Once your Access Transparency transparency log (in beta) writes a leaf version that your release does not rebuild, `axt-verify` reports every event whose leaf has that version as a verification failure, with exit status `1`. That holds even when the event has none of the version's optional fields, such as `user_profile_id` in `0x02`. Leaves of versions your release rebuilds still verify as before.

Run a release that rebuilds the version (`v0.2.0` or later for `0x02`) on the same `--state` file. The failures clear, and the append-only check continues from where your last run ended.